**Test results and a new question from the user are ready at the same moment. Which goes first in the message to Claude?**

The tool results go first and the user's text follows them. This applies to an async tool loop on the Claude Messages API, where a slow tool call is answered with a `running` result and its final `tool_result` block is sent later. If that late result shares one `user` message with something the person just typed, put the text after the results.

In the sample Python async tool loop, `add_results` is the place to do this. It currently expects only results in the last message, so keep the user's text stored separately and have `add_results` assemble each `user` message in that order.